# Worked Example: Reviewing a Draft Workflow for the Claude Security GitHub Action

A teammate proposes a workflow for Anthropic's Claude Security GitHub Action. The draft points at a branch of the action, triggers on `pull_request_target`, passes `--settings` in `claude_args` to keep a deny rule, and asks to install the Claude GitHub App. The reviewer leaves four comments.

**The branch reference.** The action runs with `sudo`, so it must be pinned to a release's full commit, never a branch. The latest commit is on the plugin's page and goes after the `@` in each workflow. No warning announces newer releases.

**The trigger.** The action's rules forbid `pull_request_target`, along with `uses: ./...`, `services:` and starting a server in the job. The pull request sample triggers on `pull_request`.

**The arguments.** `claude_args` adds arguments for Claude Code. It may not carry `--settings`, and it may not allow a git command, the `Skill` tool or a GitHub MCP tool. The deny rule itself does belong there:

```yaml
with:
  claude_args: --disallowedTools "Read(./secrets/**)"
```

The reviewer adds that a `Read` rule does not block every shell command, so secrets should stay out of the repository.

**The App.** The action needs no GitHub App. The Claude GitHub App should be installed only for another Claude feature, because with `id-token: write` a step outside the scan's sandbox can get the App's token, and that token can write to the repository.